**A 60-second limit that can block runner startup**

Sixty seconds of a folder hanging or erroring became enough to keep a Claude Code self-hosted runner, or one of its sessions, from starting. Version 2.1.345 brought this in on December 10, 2026, and labeled it breaking. An operator facing such a startup failure should check the hooks folder, which is the one passed with `--hooks-dir`.